**Steps to change the VAT ID on an existing Claude Team plan?**

For a Claude Team plan that is already signed up, the same steps work for adding a Tax or VAT ID and for changing one:

1. Go to Billing Settings.
2. Click the "Update" button next to your payment method.
3. In the payment update form, look for the field to enter or update your Tax or VAT ID.
4. Enter the ID, or modify the one that is there.
5. Save your changes.

The saved ID applies to future billing cycles only. Previously completed invoices cannot be updated retroactively.